**I've always resent the entire message history on every Messages API call. Should I keep doing that after Claude's server-side compaction kicks in?**

You shouldn't. Server-side compaction (beta `compact-2026-01-12`) summarizes a long conversation and returns a content block of type `compaction`. By then the server has already discarded the history that came before the most recent such block, so sending it again is pure overhead.

There is a practical risk as well: on long runs, the accumulated history can push the request past the 32 MB request-body limit. The Claude Cookbook's Python agentic search harness therefore trims its message list after every turn, dropping what precedes the latest `compaction` block while keeping the original user prompt as the first message, so the request still opens with a user turn.